A system card, in the case of Claude Fable 5.1 and Claude Mythos 5.1, is the Anthropic document that reports safety evaluations and deployment decisions. Both topics are covered for both models in the same card. Claude Fable 5.1 is the legacy Fable model released September 1, 2026, and Claude Mythos 5.1 offers the same capabilities only to organizations verified through Anthropic's verification programs. The card is published at https://www.anthropic.com/claude-fable-5-1-mythos-5-1-system-card.